**Q: Leading underscore means private in Python, so `_request_id` on Anthropic responses is off limits, right?**

Not here. In the Anthropic Python SDK, `_request_id` is a public property in spite of the prefix, and every response object exposes it. The SDK fills it from the `request-id` response header, giving you a string that starts with `req_`:

```python
message = client.messages.create(
    model="claude-opus-5-6",
    max_tokens=1024,
    messages=[{"role": "user", "content": "Hello"}],
)
print(message._request_id)  # req_018EeWyXxfu5pfWkrYcMdjWG
```

You are meant to use it. When you report a failed Claude API call to Anthropic, this is the value to log, so write it out alongside your own record of the failure.